**Code in Claude Desktop on 3P**

Code in Claude Desktop on third-party (3P) is Claude Code embedded in the desktop app. Its engine is the same one that the standalone Claude Code CLI runs. On top of that engine, the app provides a graphical session manager. Code also inherits the Claude Desktop on 3P configuration automatically, so the settings that an administrator deploys for the app are the starting point for Code sessions as well.